**Q: What do I send to get the second batch of group members?**

First week on the Claude Compliance API! The group members response has something called `next_page`. Is that a page number I should increment?

**A:** No, it's an opaque token, meaning you shouldn't parse or edit it. Copy it exactly into the `page` query parameter of the next request, and keep going until `has_more` is `false`. The same scheme covers organizations, users, roles, role permissions, groups, group members, projects and project attachments, all of which use `page` in place of `after_id` and `before_id`. If you increment or otherwise mangle the token, a malformed value returns a 400 `invalid_request_error`. The wording of that message is specific to each endpoint.